A cookbook publisher runs a recipe-editing agent that hands pieces of work to subagents. The finance lead wants usage totals per agent and worries that the delegated calls will land in a separate pile.

A self-hosted Claude Managed Agents server can label every model call through `inference.headers`, a file-only map of request headers. A value written as `{ from: agent_id }` carries the ID of the session's agent, even on a subagent's calls, so delegated work totals under the agent that the session belongs to.

Three more sources allow finer breakdowns: `request_id` is the ID of the model call, `session_id` is the ID of the session, and `environment_id` is the ID of the session's environment. Example entries in the map, with header names picked by the publisher:

```yaml
x-agent: { from: agent_id }
x-call: { from: request_id }
x-environment: { from: environment_id }
```